How can an organization have Zero Data Retention (ZDR) while working with Claude's most capable models? If it is eligible, it can have Sealed Safety Data written to storage it owns, so that Anthropic doesn't retain its prompts and responses. People at the organization also take on the review of Safety Cases. Anthropic calls this combination Enterprise Frontier Safeguards (EFS), and it is currently in beta.